When a task needs the same tool forty times, forty trips through the model can be replaced by one script. Claude writes Python that invokes the developer's tool repeatedly from the sandbox, and only the script's printed output returns to the model. The developer's process still handles each call, receiving normal `tool_use` blocks, many at a time. The tool must be marked `allowed_callers` for this to work. On the Claude developer platform, the feature is called programmatic tool calling.